Finished work rather than suggestions is what AI returns once it is embedded in real workflows, according to Anthropic. In that arrangement the AI works from the analysts' own spreadsheets, drafts on the legal team's own templates and makes updates in the CRM where the sales reps live. Employees who use AI in this embedded way are the ones seeing real results, Anthropic argues in the foreword of its guide to deploying Claude Cowork.